**Q: Retention setting for memory history? We want a full year to study how our agent's conventions drift.**

Plan on exporting it. Claude Managed Agents (beta) keeps each memory version, the immutable `memver_...` snapshot that every change to a memory creates, for 30 days counted from the moment it's written. After that the version might be deleted. One exception applies: the recent versions of a live memory, meaning one that hasn't been deleted, are always kept regardless of age. The exception won't give you a complete year for a memory that changes often. To hold history for longer, export versions through the API before they pass 30 days, by listing a store's versions and retrieving each one for its full `content`.